**We compare models by overriding `model` on individual Claude Managed Agents sessions. The agent has a `"us"` geography pin. Do the test sessions keep it automatically?**

No. The override you pass at session creation replaces the agent's entire `model` object, and `inference_geo`, the pin that chooses which geography serves model requests, is one of that object's fields. Leave it out of the override and the session has no pin, so its requests follow the workspace's default inference geo.

To keep the pin, repeat it in the override's `model` object, where it is applied to that session:

```json
{"id": "claude-opus-5-6", "inference_geo": "us"}
```

The override's model must support geographic inference pinning, or setting the field returns a 400. The override affects that one session only.